The operations lead at a marketing agency gets a complaint: a command the team relied on in Claude has vanished, and another seems to have been swapped for something different. Nobody remembers touching either.

The Compliance API's activity feed keeps a history of these events under three types. `claude_command_created` means a command was created, `claude_command_deleted` that one was deleted, and `claude_command_replaced` that one was replaced. One request can filter on all three:

```
GET /v1/compliance/activities?activity_types[]=claude_command_created&activity_types[]=claude_command_deleted&activity_types[]=claude_command_replaced
```

Every such record has an `actor`, which tells the lead who acted. The command itself is described by `command_id` and `command_name`. Both fields are optional and can be null in all three types, so a script that matches on the name must cope with records where it is missing. The `activity_types[]` filter cannot be combined with `exclude_activity_types[]`.